**`tool_choice` of type `tool` in the Claude API**

`tool_choice` is the request parameter that controls how Claude calls the tools it is given. With `type` set to `tool`, it forces Claude to always call one specific tool, and that tool must be identified in a `name` field. In the Anthropic Python SDK:

```python
tool_choice={"type": "tool", "name": "print_sentiment_scores"}
```

Here `print_sentiment_scores` is a tool that the developer has defined. Claude Haiku 5.5 accepts this forced setting. Claude Opus 5.5, Claude Sonnet 5.5 and Claude Fable 5.1 reject it with a 400 error.